**We run a nightly cleanup that archives old memory stores and deletes old sessions. I believed an active Managed Agents dream locks its inputs with a 400. Correct?**

No. In Claude Managed Agents, the 400 guard on a `pending` or `running` dream only stops you from archiving the dream resource itself. It does not cover the dream's stores. A dream (research preview) is the job that reads a memory store and past sessions to build a reorganized store, and it fails if those inputs disappear mid-run:

- Archiving or deleting the input memory store produces `input_memory_store_unavailable`.
- Deleting an input session produces `input_session_unavailable`.

Have the cleanup job skip any store or session used as input by a dream whose status is still `pending` or `running`.